**Q: I've been reading about the privacy-legal plugin, and my understanding is that a new subcontractor BAA can show up as a policy gap under HIPAA, even though it's a contract and not a notice. Have I got that right?**

Yes. For a HIPAA footprint, meaning a covered entity or business associate, the policy-monitor skill in Anthropic's claude-for-legal repository diffs practice against the Notice of Privacy Practices (NPP, 45 C.F.R. § 164.520). A BAA (business associate agreement) signed with a new subcontractor flowing PHI (protected health information) counts as a gap when there is no matching NPP refresh. More broadly, the sweep flags saved outputs that imply new uses or disclosures, new routine categories, or changes to patient-rights mechanics.